No download charge and no restriction by plan: those were the terms Anthropic gave on May 1, 2024 for its new mobile app for Claude. People on any Claude plan, Pro and Team among them, can get it at no cost by finding it on the Apple App Store. The app Anthropic made available to all Claude users this way is the Claude iOS app.